Subscribers to a streaming yoga service have been cancelling, and Aisha is preparing a series of emails to keep them and point them to features they have overlooked. Her manager asks how they will know it helped.

The `campaign-plan` skill in Anthropic's marketing plugin (anthropics/knowledge-work-plugins) treats this as a retention/engagement campaign and lists five success metrics. Churn rate change, the shift in how many customers leave, measures customer retention improvement. Engagement rate measures interactions with campaign content. NPS or CSAT change, a movement in either of those customer survey scores, measures satisfaction improvement. Upsell/cross-sell revenue measures expansion revenue. Feature adoption measures usage of promoted features.

Churn rate change speaks directly to Aisha's cancellation problem. Feature adoption tells her whether subscribers used what the emails promoted, and engagement rate shows whether they interacted with the emails.